**I assumed I'd have to read the agent's report myself, send feedback, and loop. Is that how outcomes work in Claude Managed Agents?**

That loop is built in. Once a session receives a `user.define_outcome` event, the Managed Agents harness scores every iteration of the work against the rubric you wrote, and the agent keeps revising until the work passes. Your part is writing good criteria and, if you like, setting the ceiling on rounds.

The ceiling is `max_iterations`. It is optional, it falls back to 3 when omitted, and 20 is the highest allowed value. In Python, with `STARTER_RUBRIC` being your rubric string:

```python
{
    "type": "user.define_outcome",
    "description": "Write a competitor-pricing report as report.md",
    "rubric": {"type": "text", "content": STARTER_RUBRIC},
    "max_iterations": 5,
}
```